**Q: Our tunnel's page in claude.ai has no Connect tokens section at all. Am I missing a permission?**

A missing **Connect tokens** section is one of the marks of a research preview MCP tunnel. The others are a **Beta** badge or a **Beta token** on the tunnel's page, and any one of them identifies the tunnel as coming from the research preview.

If your Claude Enterprise organization already has such a tunnel, read "Upgrading from research preview" before you begin the Docker Compose setup. That setup has an Owner create a connect token, the credential that a tunnel client connects with, under **Connect tokens**, so the upgrade guidance comes first.